With nothing configured beyond the type, a Claude Managed Agents (beta) agent whose definition contains `{"multiagent": {"type": "multiagent_20261001"}}` can already delegate tasks to subagents and write workflows, the programs that run many agents in the background. It can also rely on agents that it, or one of its workflows, defines itself. These abilities come from defaults: `subagents` is on, `workflows` is on, and the `inline_agents` setting found under each of them is on. The type is unavailable on Amazon Bedrock.